A finance systems administrator has just rewritten several rules that map transactions to ledger accounts, and he worries that some entries will land in the wrong place or nowhere. The tres-report-advisor report catalog in the TRES Finance plugin for Claude Code is direct about the TRES Finance ERP Pre-Sync report: "Always review this before syncing to catch missing accounts and wrong mappings."

He exports it before pushing anything to the ERP, the company's accounting system. The catalog lists four jobs for it, and all fit his case: finding misconfigured transactions, locating transactions that have no chart-of-accounts (COA) rules, verifying debits and credits, and testing rules before the sync runs.